The Claude SDK tool runner, a beta helper that automates the tool-calling loop, supports both streaming and compaction. Server-side compaction is one way to compact while using it. Two identifiers are involved: the beta `compact-2026-01-12`, and a `compact_20260112` edit placed in `context_management`. The beta name uses hyphens, while the edit name uses an underscore and an unbroken date.